Quality control at every stage, a chance to review outputs before moving on, room to pause and resume, and clear checking of prerequisites are the four stated benefits of running an initiation report one task at a time. They explain why initiating-coverage, the five-task equity research skill in Anthropic's financial-services repository, offers no end-to-end execution: its tasks do not run automatically one after another, and each needs its own explicit request and verification.